# Decision guide: which hook event to use in the Python Agent SDK

A hook is a callback that the Python Agent SDK (`claude-agent-sdk`) runs when a particular event occurs. The `HookEvent` type lists ten events for Python. Pick one by the moment at which your code needs to run.

**Around a tool call**

| Your code needs to run | Event |
| :- | :- |
| ahead of tool execution | `PreToolUse` |
| once a tool call has succeeded | `PostToolUse` |
| when a tool execution fails | `PostToolUseFailure` |
| when a permission decision is needed | `PermissionRequest` |

`PostToolUse` follows successful calls. Code that should record both outcomes of a tool call needs `PostToolUseFailure` alongside it.

**Around the conversation**

| Your code needs to run | Event |
| :- | :- |
| as a prompt is submitted | `UserPromptSubmit` |
| before messages are compacted | `PreCompact` |
| for a notification event | `Notification` |
| when execution is stopping | `Stop` |

**Around a subagent**

| Your code needs to run | Event |
| :- | :- |
| as a subagent starts | `SubagentStart` |
| as a subagent stops | `SubagentStop` |

`Stop` and `SubagentStop` are separate events. The first is called when execution stops, and the second is called when a subagent stops. To track how long a subagent ran, for example, pair `SubagentStart` with `SubagentStop`.

**When none of the ten fits.** `HookEvent` is a `Literal` of exactly these names. The TypeScript Agent SDK supports additional hook events that Python lacks, so hook code ported from TypeScript should be checked against this list before the event names are reused.